Supervision is the organizing idea when a privacy-legal user says they practice in government, legal aid or a clinic. Claude asks about restrictions on the user's practice, who must sign off before anything is communicated externally, how data protection impact assessments (DPIAs) and data subject access request (DSAR) responses get reviewed, and who the supervising attorney is. This routing is defined in the plugin's `cold-start-interview` skill, published in Anthropic's claude-for-legal repository on GitHub.